A cloned login page can be tied to other attacker infrastructure, such as a fake Telegram account presenting itself as "Customer Support." Finding those links requires collecting evidence from the impersonation, classifying it, following the leads, and drawing the adversarial network as a graph. The investigation ends in a report that explains the process, profiles the threat actor, and reconstructs a timeline of the attacker's actions. According to Anthropic's July 22, 2026 article, this is the workflow of the Recon Agent, which the cybersecurity company Outtake built on Claude.